Scheduled runs that still fire after a service account has lost `roles/claude.user` are expected behavior for Managed Agents on Claude Models on Google Cloud (Anthropic managed). If that account created the deployment behind the runs, its access was checked at that moment only, so a later revocation changes nothing. To halt the runs, act on the deployment itself and pause or archive it.